**Explicit cache breakpoint on the system prompt**

An explicit breakpoint on the system prompt is a `cache_control` marker attached to a system text block in the Claude Messages API. To set one, pass `system` as a list of blocks instead of a plain string. Later requests that share the same static prefix, such as the remaining tasks in an eval, then read it from the prompt cache instead of rewriting it. This example uses the Anthropic Python SDK:

```python
system = [{"type": "text", "text": system, "cache_control": {"type": "ephemeral"}}]
r = client.messages.create(
    model=model, max_tokens=4096, system=system, tools=TOOLS, messages=messages
)
```